**Changing one setting in a Corporate Legal practice profile**

A user of the Corporate Legal plugin who wants to adjust risk posture, escalation contacts or active modules does not have to repeat the whole cold-start interview (the one handled by the cold-start-interview component). A single item in the corporate practice profile can be changed through a guided process. According to the plugin's listing in the Claude marketplace, that process is provided by the component named customize.